`password` and `passWord` are two spellings of the meeting password parameter in the Zoom Meeting SDK for Web. Component View, the embeddable interface, uses `password` in all lowercase. Client View, the full-page interface, uses `passWord` with a capital W. The Zoom plugin's Component View skill flags the lowercase form with a comment in its join example.

```javascript
await client.join({
  signature: signature,
  sdkKey: sdkKey,
  meetingNumber: meetingNumber,
  userName: userName,
  password: password,  // lowercase!
  userEmail: userEmail,
});
```